An architect at a property-management firm is planning two projects. A new tenant-messaging assistant needs AWS access control and AWS billing along with the full Claude API. An older maintenance-triage tool is built around Amazon Bedrock's own ecosystem. The architect wonders whether one AWS route to Claude has replaced the other.

Claude Platform on AWS and Amazon Bedrock coexist, and the choice depends on the need. Claude Platform on AWS, which Anthropic operates, is the pick when a project needs AWS-native IAM (Identity and Access Management) and billing together with full Anthropic API parity. That parity is same-day and has some per-feature exceptions. Amazon Bedrock, which AWS operates, is the pick when a project needs Bedrock's own ecosystem.

By that rule, the tenant-messaging assistant goes on Claude Platform on AWS and the maintenance-triage tool stays on Bedrock.